**Q: I've been avoiding the instructions field on our @Claude identity profile because I figured whatever I type there would overwrite the whole system prompt. Is that how it works?**

No, the text is added to the system prompt and does not replace it. The field is called the instructions addendum, and the `config-guide` skill of the `claude-tag-troubleshoot` plugin describes it as "optional free text appended to the system prompt."

Leaving it empty is also fine, because the addendum is optional. It is one of five things that an identity profile, a named and reusable bundle of policy for @Claude, can contain. The other four are network rules, credentials, GitHub repository permissions and plugins.